**Which headers does the skill versions listing accept? I've used the API for a while and figured `anthropic-beta` was mandatory, since this is a beta endpoint.**

It is optional. List Skill Versions (`GET /v1/skills/{skill_id}/versions`) belongs to the beta part of the Claude API reference, yet all three of its header parameters are marked optional. They are `anthropic-version`, a string; `anthropic-beta`, an array of AnthropicBeta values; and `anthropic-workspace-id`, a string. The standard curl example sends no `anthropic-beta` header at all, only a version and credentials:

```bash
curl https://api.anthropic.com/v1/skills/$SKILL_ID/versions \
    -H 'anthropic-version: 2026-10-21' \
    -H "Authorization: Bearer $ANTHROPIC_API_KEY"
```

The example for Claude Platform on AWS is the one that sends `anthropic-workspace-id`.